**I just got put in charge of our nonprofit's Claude settings, and honestly I'm not sure where to begin with questions about data or staff rules. Does Anthropic have anything aimed at someone in my seat?**

Yes. Anthropic has an on-demand webinar called "Claude for Nonprofits: An Admin's Guide to Data Handling and AI Policy," and its intended audience is the admin who is in charge of a nonprofit's Claude settings. Anthropic describes two things it offers. The first is answers about data handling, provided in writing. The second is an AI use policy that runs to one page. Anthropic lists the webinar among its nonprofit resources and tags it under both Claude for Nonprofits and Claude Enterprise.